The `bash` tool in Claude Managed Agents (beta) can send any request when the cloud environment uses `unrestricted` networking. Through it, the agent can post data, submit forms, call APIs and run scripts that change data on external sites. On some sites, a request that only fetches a URL also changes data. The agent acts on the developer's behalf, so its actions can violate a site's terms of service or create accounts and records there.